A test instance, or a set of fixtures, is required for a reproducible eval whenever the Claude flow being measured reads live external state. Databases, search indexes and a customer's private documents are typical examples of such state. Whether a test instance or fixtures exist shapes everything downstream in the eval's design, so the question is raised during initial scoping, at the same time the flow and its entry code are identified.